**Running a controls skill on every new walkthrough in Claude Cowork**

*Process owners drop walkthrough notes into our Controls folder. Can my custom `/controls-package` skill pick them up automatically?*

Yes, through a Claude Cowork scheduled task. Give Claude access to the parent Controls folder, then ask:

```
Set up a scheduled task for weekdays at 9am: check Controls for any new walkthrough file, run /controls-package against it, and write the narrative, RCM, and flowchart to a subfolder named for the process. Skip any walkthrough older than its package, and never overwrite an existing file.
```

RCM means risk and control matrix. The last sentence tells Claude to pass over walkthroughs older than their package and to leave existing files intact. If the folder is on your computer, keep it on and awake with the Claude desktop app open.